`verbatimPrompts` is a boolean option in the TypeScript Agent SDK, `false` by default, that delivers every prompt as written. When it is `true`, the SDK sends each user message with `client_composed: true`. It is intended for prompt text that includes content the end user didn't type. For control turn by turn, leave it off and set `client_composed` on individual streamed messages. The option requires TypeScript Agent SDK v0.3.280 or later and Claude Code v2.1.248 or later, and the Claude Code version bundled with those SDK releases meets that requirement.

```typescript
const options = { verbatimPrompts: true };
```